An administrator undoes a test change in Keycloak, repeats the tool call, and finds that it still fails, with `invalid_grant` or `invalid_client` logged as the `answer`. When the realm serves a self-hosted Claude Managed Agents deployment and the call is one that should succeed, comparing the time on both sides is a reasonable check. The clocks can be the cause, and Keycloak and the deployment's servers are required to differ by under 30 seconds.